Gareth runs a Model Context Protocol (MCP) server of runbooks for his operations team. When a client asks for the contents of a folder that does not exist, or points at a plain file by mistake, his server currently answers with an empty list.

SEP-2640, the MCP Skills Extension (Final, created 2026-04-23), requires an error instead. Its optional method `resources/directory/read` applies only to directory resources, meaning resources whose `mimeType` is `inode/directory`. If the URI does not exist, or exists but is not a directory resource, the server MUST return error `-32602` (Invalid params). That is the same code `resources/read` uses for unknown resources.

A request for a Markdown file such as `skill://pdf-processing/templates/invoice.md` therefore gets `-32602`, as does a mistyped path. Gareth should keep the empty `resources` array for directories that exist and hold nothing.